The **AWS access portal session duration** setting, found under IAM Identity Center → **Settings** → **Authentication**, controls how long users of in-app AWS sign-in stay signed in across restarts of Claude Desktop on 3P with Amazon Bedrock. The session defaults to 8 hours and is configurable up to 90 days. To force a user to sign in again sooner, an administrator deletes that user's active session from the IAM Identity Center console.